**One customer needs a different system prompt for a single run. Must I clone my whole agent in Claude Managed Agents just for that?**

A clone isn't needed. When you create the session, pass `agent` in its overrides form, and the change stays local to that session:

```json
{
  "agent": {
    "type": "agent_with_overrides",
    "id": "agent_abc123",
    "system": "Reply in French."
  },
  "environment_id": "env_abc123"
}
```

Five fields can be overridden this way: `model`, `system`, `tools`, `mcp_servers` and `skills`. `version` is optional in this form. Apart from `agent_with_overrides`, those five fields belong to the agent, the reusable configuration you make with CreateAgent, and they are not fields of the CreateSession request. Managed Agents is in beta, and the SDKs' `client.beta.sessions` calls add the required `managed-agents-2026-04-01` header for you.